A site pharmacist hears that a prospective participant had a stroke not long ago, takes long-term drugs that suppress the immune system, and is already in another study. She wants to know whether a draft protocol would address these.

Claude addresses all three when following the clinical-trial-protocol skill from Anthropic's anthropics/healthcare repository. Among the Section 5.2 exclusion criteria, the 3-5 for other comorbidities (coexisting conditions) cover severe pulmonary disease, which is to be specified; active neurological disease such as seizures or recent stroke; psychiatric conditions impairing compliance or consent; active autoimmune disease requiring treatment; and bleeding disorders or coagulopathy. The 2-3 for concurrent medications cover a list of prohibited medications, chronic immunosuppressants with exceptions, and concurrent trial enrollment. The immunosuppressant question turns on which exceptions the given protocol allows.